**Keeping customer tokens out of printed output in Python**

Anyone holding a Linked billing access token can bill that customer until it expires, so printing the stored record shouldn't reveal it. Anthropic's Python sample for Claude Platform OAuth (beta) declares `refresh_token` and `access_token` with `field(repr=False)`. The record also tracks `expires_at`, `refresh_expires_at`, `on_hold` (True when the refresh token might have been used) and `hold_reason` (`"lost"` or `"invalid_grant"`). This dataclass is `ConnectionTokens`, and two stubs that you fill in move it to and from your secret store:

```python
def load_tokens(connection_id: str) -> ConnectionTokens:
    raise NotImplementedError("Read the tokens from your secret store.")

def save_tokens(connection_id: str, tokens: ConnectionTokens) -> None:
    raise NotImplementedError("Write the tokens to your secret store.")
```